A veterinary clinic's appointment-reminder service, written in Ruby, sorts failed Claude API calls by running regular expressions over the error message. The developer wants a rate-limit failure to go back into the queue and an overload failure to post in the on-call channel, and matching on text feels fragile.

The Anthropic Ruby SDK offers a field made for programmatic error classification. Rescue `Anthropic::Errors::APIStatusError` and read its `.type`, which holds a Symbol such as `:rate_limit_error` or `:overloaded_error`. Those two are examples and other values exist, so the branching keeps an `else`.

```ruby
begin
  client.messages.create(
    model: :"claude-opus-5-6",
    max_tokens: 16000,
    messages: [{ role: "user", content: "Draft a vaccine reminder for a cat owner" }]
  )
rescue Anthropic::Errors::APIStatusError => e
  case e.type
  when :rate_limit_error then puts "requeue"
  when :overloaded_error then puts "notify on-call"
  else puts e.type
  end
end
```